**The baseline as a fixed expense**

The baseline is the setup a Claude API workload runs today. A measured latency search, which weighs many speed changes on an eval, runs it side by side with the candidates in every pass, and it is never removed to save money. A tight measuring budget is met in two other ways: the slice of tasks gets smaller, and the search opens with whatever makes later runs cheaper. Caching is the example of the second, for workloads where input tokens dominate the cost of a run.